**`fileCheckpointingEnabled` in `-p` runs and Agent SDK sessions**

`fileCheckpointingEnabled`, the Claude Code key that controls the file snapshots used by `/rewind`, is ignored in a non-interactive `-p` run and in an Agent SDK session. There is one exception. When your organization's managed settings set the key to `false`, checkpointing stays off in those runs and sessions too. The exception requires Claude Code v2.1.331 or later.